**We log `stop_reason` for every Claude Managed Agents run in our Rust worker. Is there a separate place where a refusal shows up?**

Look at `stop_details` on the same event. In the Rust SDK for Managed Agents (beta), `SessionStatusIdle` has an optional `stop_details` field that is present when the session stopped early. Calling `kind()` on it gives the cause, such as a refusal:

```rust
use anthropic::types::beta::sessions::events::BetaManagedAgentsStreamSessionEvents as Event;

Event::SessionStatusIdle(idle) => {
    if let Some(details) = &idle.stop_details {
        eprintln!("Stopped early: {}", details.kind());
    }
    if idle.stop_reason.kind() != "requires_action" {
        break;
    }
}
```

Log the details before the `break`, as above. The decision to leave the loop still rests on `stop_reason`.